# Decision guide: which Claude Commerce Agents code do you need?

In `anthropics/commerce-agents`, each agent's prompt, skills, tool contracts and gates are defined once, and the same definition runs on the Messages API, the Claude Agent SDK and Managed Agents. Four runnable verticals show both agents over the same libraries. Finding the right code comes down to two choices: the role and the runtime.

**Looking for what both roles share?** See `commerce-common` (import `commerce_common`), which contains config, fencing, memory, skills, grounding, presentation, the executor frame and events.

**Building for customers?** Start from `shopping-agent-core` (import `shopping_agent`), home of the shopping types, `StorefrontBackend`, prompt, tool contracts, gates and executor. Then pick a runtime:

- On the Messages API, use `shopping-agent-runtime` (`shopping_agent_runtime`), which provides `ShoppingAgent`, the turn loop.
- On the Agent SDK, use `shopping-agent-sdk` (`shopping_agent_sdk`), which includes a console.
- On Managed Agents, use the `shopping-agent/managed-agents/` directory, with its manifest and storefront MCP server.

**Building for staff?** Start from `merchant-agent-core` (import `merchant_agent`), which holds the merchant types, `MerchantBackend`, prompt, tool contracts, change guardrails, gates and executor. The runtime options are:

- On the Messages API, use `merchant-agent-runtime` (`merchant_agent_runtime`), which provides `MerchantAgent` and the analysis delegate.
- On the Agent SDK, use `merchant-agent-sdk` (`merchant_agent_sdk`), which includes an approving console.
- On Managed Agents, use the `merchant-agent/managed-agents/` directory, with its manifest, merchant MCP server and scheduled digest.

The two `managed-agents/` directories are not pip packages; the other entries above each have a pip name and an import name.